**Q: Our team does patents and open source, nothing with brands. Once I've said that in the ip-legal setup, how do the next few rounds of questions change?**

The cold-start-interview skill in the ip-legal plugin (Anthropic's claude-for-legal repository) prunes Parts 1 to 3 of the interview using your practice mix, meaning the IP areas you selected. Part 1, practice-area mix, is pre-filled with your picks, and the volume follow-up is asked only for those areas. Part 2, jurisdiction footprint, asks only the subquestions for areas you practice: a patent-only practice skips the marks question, and a trademark-only practice skips the patents question. Part 3, practice documents, requests only relevant documents, so a patent-and-OSS practice like yours is not asked for brand guidelines.